The `interval` field returned by Zoom's `/devicecode` endpoint sets how often a device may poll for a token in the Device Authorization Flow, and the device must respect it. It is usually 5 and is expressed in seconds. The example in the partner-built Zoom plugin (anthropics/knowledge-work-plugins) therefore multiplies it by 1000 to get milliseconds at the start of its `pollForToken` function:

```javascript
const pollInterval = interval * 1000; // Convert to milliseconds
let currentInterval = pollInterval;
```